**Q: So I've got a Blazor app running in WebAssembly mode and the DevExpress report viewer is misbehaving. Is the Dx Reporting plugin's Blazor skill just for server-side apps, or can it help me?**

It applies to your case. In the Dx Reporting plugin for Claude, the `devexpress-reports-blazor` skill is for adding, configuring and fixing DevExpress report viewers and the Report Designer in Blazor apps, and its description lists three modes: Interactive Server, WebAssembly and Auto. Troubleshooting an existing viewer falls within that scope, since fixing is named alongside adding and configuring. The components it covers include `DxReportViewer`, `DxDocumentViewer` and `DxReportDesigner`.